After learning that her ecology project doesn't qualify for Anthropic's free research credits, a marine biologist concludes that she isn't allowed to use Claude programmatically at all. She goes back to tagging field notes by hand.

Only the free credits are out of reach. Anthropic's External Researcher Access Program limits its free API credits to AI safety and alignment topics that Anthropic considers high priority, but that limit does not keep anyone from using the API for research. Anthropic welcomes researchers of all disciplines to buy API credits and carry out their studies on its platform.

To begin, she creates a Claude Console account, which gives immediate access to the Claude model family through the API with no need to contact Anthropic beforehand. She then purchases API credits and runs her study. No application to the researcher program is involved.